**Q: I navigate without a mouse. How do I get into the page in Cowork's preview pane, and back out again?**

Claude Desktop v1.19367.0 (2026-07-07) added keyboard access to the Cowork preview pane, and it takes three steps:

1. Press Tab until you reach the "Preview page" control.
2. Press Enter to move focus into the loaded page.
3. Press `F6` (or `Ctrl+F6`) to move focus back out.

The exit key is the one worth memorizing before you go in: `F6` and `Ctrl+F6` both return focus from the previewed page, so either works once you've finished reading or interacting with it.